A freelance translator is localizing an admin tool that manages stored credentials through the Claude API beta. Before quoting a price, he asks the client how many credential failure messages need wording.

The Claude API's Beta reference defines error details objects for seven credential-related error codes:

- `credential_already_exists`
- `credential_auth_required`
- `credential_host_in_use`
- `credential_host_not_allowed`
- `credential_host_restricted`
- `credential_limit_exceeded`
- `credential_read_only`

Each code appears in the `error_code` field of its own object, so the tool can map one translated message to each string. Similar names can hide different meanings. `credential_host_not_allowed` says that the request includes a host no credential may reach. `credential_host_restricted` says that the organization has a network rule that blocks requests to a host in the request or requires approval for them. The translator quotes for seven messages and words those two separately.